Should-trigger queries are test prompts that an Agent Skill is expected to activate on, and they check whether the skill's `description` captures its scope. They should vary along four axes. Phrasing ranges over formal, casual, and text with typos or abbreviations. Explicitness runs from naming the domain ("analyze this CSV") to describing the need without naming it ("my boss wants a chart from this data file"). Detail mixes terse prompts with context-heavy ones containing file paths, column names and backstory. Complexity varies the number of steps and decision points.